Numbers such as 30000, 3 and 5000 are passed to Claude API context editing (beta) through small constructor types in the Anthropic C# SDK. `new BetaInputTokensTrigger(30000)` fills `Trigger`, `new BetaToolUsesKeep(3)` fills `Keep`, and `new BetaInputTokensClearAtLeast(5000)` fills `ClearAtLeast`. These are example values, and any of the three settings may be omitted. All three belong to `BetaClearToolUses20250919Edit`, which reaches a beta request inside `BetaContextManagementConfig.Edits`. The snippet sets only `Keep`.

```csharp
Betas = ["context-management-2025-06-27"],
ContextManagement = new BetaContextManagementConfig
{
    Edits = [new BetaClearToolUses20250919Edit { Keep = new BetaToolUsesKeep(3) }],
},
```